Mercado Libre, the Latin American e-commerce and financial technology company, became one of the earliest adopters of Claude Code in 2025. At the time of Anthropic's case study on the company, more than 23,000 developers across the organization used the tool. The case study gives the figure as "23,000+ developers" and describes a rollout that covered Mercado Libre's engineering organization.